**I expect three tool calls from my agent, so my client waits for all three before replying. Only two ever show up. What's stuck?**

Your client and the server may be waiting on each other. In a Claude Managed Agents (beta) session with async tools, which let the agent work while calls run, the server can hold back a call until you've answered others. The third call might not appear before you respond to the first two. Answer each call on its own, without waiting for more to arrive.

Check your coverage as well. The client must handle every custom tool that the agent has, and every call that can need confirmation, including `agent.tool_use` and `agent.mcp_tool_use` events whose `evaluated_permission` is `ask`.